**The mock `get_expenses` tool**

`get_expenses` is part of the mock team expense API in the Claude Cookbook's Programmatic Tool Calling tutorial (November 24, 2025). It returns all expense line items for one employee in one quarter and takes two inputs, `employee_id` and `quarter`:

```json
{"employee_id": "ENG001", "quarter": "Q3"}
```

Because each call covers a single employee, the baseline Python agent, which ran claude-sonnet-4-6 with traditional tool calling on the Claude API, needed one call per engineer. It made eight, for ENG001 through ENG008, all with the quarter Q3.